An analyst keeps a tiny TypeScript utility that asks Claude one question and prints the answer, with no follow-up and nothing to remember. The project is pinned to TypeScript Agent SDK 0.2.x, and she wants the shortest call that works there.

In the V2 API of Agent SDK 0.2.x or earlier, `unstable_v2_prompt()` handled simple single-turn queries that need no session. The call is awaited, and the answer is read from `result.result` once `result.subtype` equals `"success"`:

```typescript
import { unstable_v2_prompt } from "@anthropic-ai/claude-agent-sdk";

const result = await unstable_v2_prompt("What is 2 + 2?", {
  model: "claude-opus-4-7"
});
if (result.subtype === "success") {
  console.log(result.result);
}
```

This function was removed in TypeScript Agent SDK 0.3.142 and is no longer supported. If she upgrades the utility to that version, the same question has to go through `query()`.